Stopping after a single `text()` call leaves a Java program one step short of Claude's words. The call on a content block only leads to a text block, and only when the content block holds one, which is why it is paired with `ifPresent`. The printable text comes from a second call on that text block. In Anthropic Java SDK terms, the sequence is `contentBlock.text()` and then `textBlock.text()`, shown below in JDK 25 style.

```java
Message message = client.messages().create(params);

message.content().forEach(contentBlock ->
    contentBlock.text().ifPresent(textBlock -> IO.println(textBlock.text())));
```